**Finding patients who would otherwise go undetected**

Some patients qualify for a life-saving treatment, or for better evidence-based management, and nobody notices. Identifying those patients is the purpose of a healthcare-native AI platform called Qualified Health. Its partner in Texas runs health institutions that serve patients across the state and ranks among the largest public university systems in the United States: the University of Texas System. Anthropic covers this Claude-based work in a customer case study.